**How to Run Steps 1 to 3 of the S&P Global Tear-Sheet Workflow**

The tear-sheet skill in the S&P Global plugin (repository anthropics/financial-services) gives Claude an ordered procedure for gathering what a company profile needs.

**Step 1: Identify the inputs.** Up to four things are collected: the company name or ticker, the audience, optional comparable companies, and an optional page length preference that overrides the audience's default. A ticker given alone is resolved to the full company name through an initial query, for example with the company info tool. When no audience is specified, Claude is told to ask.

**Step 2: Read the matching reference file.** Depending on the audience, that file is `references/equity-research.md`, `references/ib-ma.md`, `references/corp-dev.md` or `references/sales-bd.md`. It defines the sections, a query plan, formatting guidance and page length defaults.

**Step 3: Pull the data.** The intermediate file directory is created first:

```bash
mkdir -p /tmp/tear-sheet/
```

Queries then go through the S&P Global MCP tools, also known as the Kensho LLM-ready API. These structured tools cover financial data, company information, market data, consensus estimates, earnings transcripts, M&A transactions and business relationships.

The query plan, a list of 4-6 data retrieval steps, guides the calls. Its steps are starting points rather than rigid constraints, and complete data takes priority over a low number of calls. After each step, Claude writes the results at once to the intermediate files that the plan names, since data on disk is protected from context degradation in long conversations.